Link moves are not a self-service action in the Verification Portal. For Claude user profiles, a link connects an AWS account (Amazon Bedrock) or a Google Cloud project (Claude Models on Google Cloud (Google managed)) to the organization that creates the profiles. Moving that link from one organization to another goes through your Anthropic account team. So does adding links once you've reached the portal's limit. Pick the organization carefully before linking, because you can't unlink an account or project yourself.